A developer at an engineering consultancy is writing a script that labels the firm's claude.ai projects by client, so that spend can be grouped later. Before shipping it, she wants to know whether the API she is relying on is generally available and what her requests must declare.

The project tag endpoints on Claude Platform, which set tags on claude.ai projects through an Admin API key, are in beta. Their beta header value is `ce-project-tags-2026-10-09`, and the script should send that value as its beta header on project tag requests. Because the feature has beta status, she notes that in the script's README and keeps the header value in a single constant, so it appears in one place in the code.